**Design note: a tool-using Java component that stays on non-beta types**

*Context.* The component gives Claude a bash tool and a text editor tool through the Claude API Java SDK. The team wants one consistent set of types throughout the component.

*Decision.* All request and response types come from `com.anthropic.models.messages`, the non-beta package. It supplies three groups of classes that the component uses.

The first group describes the request and the reply: `MessageCreateParams`, `Model`, `Message` and `StopReason`. The `StructuredMessage*` classes are also in this package, should the component need them later.

The second group covers content blocks and caching: `TextBlockParam`, `ContentBlockParam`, `ToolUseBlockParam`, `ToolResultBlockParam` and `CacheControlEphemeral`.

The third group is the tool classes, whose names start with `Tool`.

```java
import com.anthropic.models.messages.ContentBlockParam;
import com.anthropic.models.messages.Message;
import com.anthropic.models.messages.MessageCreateParams;
import com.anthropic.models.messages.Model;
import com.anthropic.models.messages.StopReason;
import com.anthropic.models.messages.ToolBash20250124;
import com.anthropic.models.messages.ToolResultBlockParam;
import com.anthropic.models.messages.ToolTextEditor20250728;
```

*Alternatives considered.* The SDK also has `BetaTool*` classes. They are beta-endpoint types in `com.anthropic.models.beta.messages`, so they fall outside a component limited to non-beta types. Tool use with annotated classes is supported in the Java SDK as well, but it is a beta feature and was set aside for the same reason. The Agent SDK could not be considered, because it is not yet available for Java.

*Consequence.* Every message, content block and tool import in this component begins with `com.anthropic.models.messages`. A `BetaTool*` import here signals a departure from the design.